The IAM roles that Anthropic uses to ingest, read and maintain data in a customer-held Enterprise Frontier Safeguards (EFS) bucket cannot use the bucket's KMS key except by way of Amazon S3. In the CloudFormation template their key statements are `EncryptThroughS3` (ingest), `DecryptThroughS3` (read) and `EncryptAndDecryptThroughS3` (maintenance). Each one carries a `StringEquals` test for the value `s3.${AWS::Region}.${AWS::URLSuffix}`, and the condition key being tested is `kms:ViaService`.